Building a separate custom integration for every tool is what the agent platform Dust avoids by acting as a client of one standard interface, through which its agents can query a database, create an issue or update a CRM record. It also works in the other direction, acting as a server that makes Dust's agents and context available to compatible outside systems. The standard behind both roles is the Model Context Protocol (MCP), created by Anthropic as an open way to connect models to tools.